Once a month, the editor of a neighborhood newsletter wants to see edits marked as tracked changes in Word. On every other day, the app built for her has Claude make small, plain corrections. The developer currently maintains two instruction files and swaps them by hand.

A single Agent Skill can cover both through the "conditional details" pattern. The Skill's main file, `SKILL.md`, shows the basic content and links advanced content behind labels stating when it applies. Anthropic's DOCX Processing example does it like this:

```markdown
## Editing documents

For simple edits, modify the XML directly.

**For tracked changes**: See [REDLINING.md](REDLINING.md)
**For OOXML details**: See [OOXML.md](OOXML.md)
```

Claude reads `REDLINING.md` or `OOXML.md` only when the user needs those features. A quick correction uses the inline guidance alone, and the monthly tracked-changes request brings in `REDLINING.md` without any manual swapping.